`files_from_dir`, imported from `anthropic.lib` in the Anthropic Python SDK, supplies the `files` argument when a local directory becomes a custom skill for Claude Managed Agents (beta). A custom skill is a directory containing `SKILL.md` plus supporting files. The object that `client.skills.create` returns exposes `skill.id` and `skill.latest_version_id`. Agents on Amazon Bedrock get skills from folders rather than the Skills API.

```python
import anthropic
from anthropic.lib import files_from_dir

client = anthropic.Anthropic()

skill = client.skills.create(
    files=files_from_dir("example_skill"),
)

print(f"Created skill: {skill.id}")
print(f"Latest version: {skill.latest_version_id}")
```